An event handler that fails on the first unfamiliar string is too brittle for Claude Managed Agents tool-use events. If the handler matches only the policy names and reason codes it was written for, give it a fallback path so that it continues when something else arrives. Two fields call for this tolerance: `evaluation.type`, which names the permission policy behind a call's outcome, and `reason_code`, which the server adds to `ask` and `deny` results under the `auto` policy.